To help people judge how far they can trust an answer from its internal analytics agent, which runs on Claude, Anthropic's data team has each response state where the answer came from. That statement covers the tier used, ranked semantic layer › curated reference › raw table, together with the freshness of the data and the owner of the data model. By the team's own June 2026 account, this information leaves the correctness of the answer unchanged. The team's name for it is the provenance footer.